**Q: I'm new to the Anthropic Terraform provider. When I list External Storage, what do I actually get back for each entry?**

Every element of `items` in the `anthropic_beta_external_storages` data source has eight read-only attributes:

- `id`, the External Storage ID
- `display_name`, a human-friendly name that is null if none was set
- `created_at` and `updated_at`, both strings
- `provider_config`, nested attributes describing the bucket
- `setup_template_version`, a string that can be null
- `status`, also nested attributes
- `user_profile_id`, the user profile the storage is bound to, or null

If your configuration reads `display_name` or `user_profile_id`, allow for null, because an entry may have no name or no bound profile.